**Who runs the function when Claude uses a tool**

When an application on Google Cloud's Vertex AI gives Claude tools, the work is split between two parties. Claude asks for a function to be run, and the developer's server is the one that calls it and sends the output back so that the conversation can continue. With a question that needs several tools, this request and reply happen more than once before the final answer. Claude's request travels in a ToolUse block, and the server's reply travels in a ToolResult block.